**Engineering rules for a Swift agent that depends on Claude's prompt cache**

This agent, written in Swift, edits code through repeated tool calls to the Claude Messages API. Each step is normally a new API call, which is the pattern prompt caching speeds up, and the agent keeps a summary of the code base in its prompt. The rules below protect its cache hits.

**Rule 1: serialize `tool_use` blocks with a stable key order.** A hit needs the prompt to be 100 percent identical, text and images alike, up to and including the block marked with `cache_control`. Swift, like Go, can randomize key order when converting to JSON. A tool input holding the keys `path` and `line` may come out in either order, and that difference can break the cache.

**Rule 2: leave `tool_choice` alone during a task.** Changing it invalidates the cache and forces a new entry.

**Rule 3: decide early about screenshots.** The cache is also invalidated when a prompt goes from having no images to having some, or the reverse, wherever in the prompt they appear.

**Rule 4: fix the reasoning settings per task.** The thinking configuration and `output_config.effort` should be consistent from one call to the next.

**Rule 5: do not expect a test workspace to warm up production.** On the Claude API, Claude Platform on AWS and Microsoft Foundry, each workspace builds a separate cache, even inside one organization. On Amazon Bedrock and Claude Models on Google Cloud (Google managed), caches are isolated by organization only.